**Keep the terminal open when the second tunnel client fails**

Don't move to a fresh session after the extra tunnel client fails while you replace a Claude Enterprise MCP tunnel's connect token on Docker Compose. The recovery steps identify the failed container through a variable assigned when the second client was started, so they belong in the shell where the switch ran. The assignment filters out the original container's ID, held in `$OLD`:

```bash
NEW=$(docker compose ps -aq tunnel-client | grep -v "$OLD")
```

The result, the second client's container ID, is `$NEW`.